A tool that requests or queues a payment is the right payment tool for a Claude agent that must never pay. It lets Claude put a payment in front of a person, who then releases it. The other half of this setup is omission: the agent receives no tool capable of moving money. Anthropic lists this as one of three setups for agents that work with payments and use its "Payments, account numbers, and financial records" system prompt block, which tells Claude to prepare payment requests and leave the release to a person.